At a ski resort, a small service is supposed to turn lift and snow data into friendly morning reports. Its service account can list resources but was only ever given read access, and nobody is sure what else it lacks.

For Claude Models on Google Cloud (Anthropic managed), the identity that makes the calls needs two things. The first is the IAM role `roles/claude.user`, granted on the Google Cloud project. The read-only `roles/claude.viewer` covers `get` and `list` permissions, while `roles/claude.user` adds creating and changing workspace resources, which includes sending messages. The second is Application Default Credentials for that same identity, the Google credentials that the calls authenticate with.

```bash
gcloud projects add-iam-policy-binding my-project-id \
  --member="serviceAccount:my-app@my-project-id.iam.gserviceaccount.com" \
  --role="roles/claude.user"
```

After the grant, the resort's developer confirms that Application Default Credentials exist for that service account.